A support engineer at a game studio wants Claude to look at a bug ticket whenever a player reopens it on GitHub, and he isn't sure which repository changes Claude can notice.

GitHub triggers on Claude Code cloud scheduled tasks, saved prompts that run in the cloud and are in research preview, respond to three event categories:

- **Pull request** events fire when a PR is opened, closed, assigned, labeled, synchronized, or otherwise updated.
- **Release** events fire when a release is created, published, edited, or deleted.
- **Issue** events fire when an issue is opened, edited, closed, reopened, labeled, assigned, or otherwise updated.

His case is an Issue event, since reopening is on that list. He can choose that one action or all Issue actions. Each matching event starts its own independent session, the repository needs the Claude GitHub App, and webhook events beyond the hourly caps are dropped until the window resets.